**Which controls regulated organizations get with Claude's legal tools**

Regulated organizations require enterprise controls, and Anthropic lists five examples that apply to its legal offering: ISO/IEC 42001:2023 certification, custom data retention, audit logs, SCIM (System for Cross-domain Identity Management), and SSO (single sign-on). In its guide "Claude for the legal industry," Anthropic states that these controls underlie all of the connectors, plugins, partner MCP apps, and pre-built agent roles that together form the Claude ecosystem for legal.